The sole in-house lawyer at a staffing agency with offices in several US states wants to know how state and industry rules will figure in her AI governance setup. Anthropic's ai-governance-legal plugin, part of the claude-for-legal repository, addresses both in its cold-start-interview skill, which tells Claude to ask first and research second.

For US state AI laws, Claude asks which states the company operates in, then researches the state-specific AI, biometrics and automated-decision laws currently in effect or pending in each one.

For sector regulation, the skill lists financial services, healthcare, employment, education and critical infrastructure. Claude asks about the company's sector and researches the sector-specific AI guidance from the relevant regulator or regulators. Both steps follow the skill's wider rule of not assuming any regulation applies and verifying that findings are current.